**One handle for reading output and steering the session**

New to the TypeScript Agent SDK, Jonas writes a desktop helper. He can loop over the agent's messages, but he assumes he needs a second client object to ask about the session or shut it down.

He already holds it. The `query()` function returns a `Query` object, declared as `interface Query extends AsyncGenerator<SDKMessage, void>`. As an async generator, it yields `SDKMessage` values to a `for await` loop. It also carries methods for controlling and inspecting the session, such as `supportedModels()`, `mcpServerStatus()` and `close()`. Jonas stores the return value in a variable instead of looping over the call directly:

```typescript
import { query } from "@anthropic-ai/claude-agent-sdk";

const q = query({ prompt: "Hello" });
console.log(await q.supportedModels());

for await (const message of q) {
  console.log(message);
}
```